A wholesale bakery's stock levels and its delivery routes are each reachable through an MCP server already. The developer of an ordering agent has begun rewriting the stock lookups as hand-made functions in his app, and he wants this agent to see stock but not routes.

The rewrite is unnecessary. Claude Managed Agents has a tool type, `mcp_toolset`, that gives an agent the capabilities exposed by connected MCP servers. Anthropic's orchestration layer runs those calls, whereas hand-made functions would be custom tools that his application must execute and answer itself.

Access through `mcp_toolset` is granted per server. He grants the ordering agent access to the stock server via the toolset and makes no grant for the routes server. A dispatch agent built later could receive access to the routes server in the same server-by-server way.